**Ten transcript segments per sentiment check**

Ten is the number of transcript segments that must pile up before a sentiment check runs on a live Zoom transcript in this pattern. Individual segments are never sent on their own. Text arriving through `client.onTranscriptData` is turned into a string with `buffer.toString('utf8')` and stored in `recentTranscripts`. At 10 entries, the handler joins them with spaces, awaits the helper `analyzeSentiment` on that combined text, prints the answer, and resets the array for the next batch. The pattern comes from the real-time sentiment analysis example, built on `@zoom/rtms`, in the Zoom plugin's RTMS skill.

```javascript
if (recentTranscripts.length >= 10) {
  const combinedText = recentTranscripts.join(' ');
  const sentiment = await analyzeSentiment(combinedText);
  console.log(`Sentiment: ${sentiment}`);
  recentTranscripts = [];
}
```